A Claude Enterprise administrator who wants a Plugin's content scan result, its reach or the organization's installation preference for it can find them in the retrieved Plugin. This excerpt comes from an example response:

```json
{
  "content_scan": {
    "assessment": "warn",
    "reason": "credential_exposure",
    "status": "completed"
  },
  "organization_installation_preference": "auto_install",
  "organization_installation_preference_inherited": true,
  "reach": "contained"
}
```

The endpoint returning it is Get Plugin, `GET /v1/organizations/plugins/{plugin_id}`, in the Claude Plugins API, which is closed to organizations with HIPAA readiness enabled.